**Q: I've run IT governance for years, and in my experience central oversight ends up restricting who may build. Does Tines 3B work that way too?**

Not according to its Claude Marketplace listing. The listing says Tines 3B gives IT and Security teams centralized oversight "without limiting who can build." That oversight covers four areas: credentials, execution, usage and costs. In the arrangement the listing describes, teams across the organization build applications, agents and workflows with Claude, and IT and Security teams watch those four areas centrally. The listing groups this under the heading "Maintain visibility and control."